Some pull requests deserve more detail than one row of a status page's Workstreams table. For those, an HTML fragment goes beneath the table, covering What landed, Verification, Commits, Files and a collapsible list of findings:

```html
<details><summary>Confirmed findings (fixed in this PR)</summary>
<table><tr><th>#</th><th>Bug</th><th>Fix</th></tr><tr><td>1</td><td>...</td><td>...</td></tr></table></details>
```

Status pills draw on the `.pill.*` CSS classes: the `done` class marks `merged`, `tested ✓` and `verified ✓`, while `now` marks `in review`. This fragment is the per-PR write-up of the project-artifact skill in anthropics/claude-plugins-official.